Brand guidelines produced by Tribe AI's Brand Voice plugin for Claude Cowork report what is missing as well as what was found. Every missing item is written as an unchecked checkbox and followed by a specific recommendation for how to fill it, so each gap arrives with an action attached. In the plugin's guideline template, the raw markdown structure that generated guidelines are built on, this checklist is headed "Data Gaps & Recommendations".